A hotel chain links Claude to its reservations server and already runs as many connecting clients as it's allowed. An upgrade that starts a new pod alongside the old ones would leave no room for the newcomer.

When a Helm install of the MCP tunnel stack in Claude Enterprise must run at the tunnel client limit, it needs a rollout strategy that stops an old pod before starting a new one. The engineer adds `strategy` under the existing `gateway` key in `values.yaml` and applies the change:

```yaml
gateway:
  strategy:
    type: RollingUpdate
    rollingUpdate: {maxSurge: 0, maxUnavailable: 1}
```

With `maxSurge: 0`, no extra pod starts, and `maxUnavailable: 1` lets one pod go down at a time.

The strategy carries a risk in a cluster with one replica. That cluster has no connection during a rollout, and it stays down if the new pod can't connect.